**Nothing to read, and nothing broken**

A test that requires every content block in a Claude Messages API response to contain readable words can fail on a healthy reply. After a `thinking={"type": "adaptive"}` request to Claude Opus 5.6, the opening block can look like this:

```json
{
  "type": "thinking",
  "thinking": "",
  "signature": "EosnCkYICxIMMb3LzNrMu..."
}
```

The answer follows in a separate block with `"type": "text"`. The API leaves out the text of Claude's reasoning by default while still sending the encrypted `signature`, and the result is a normal thinking block with an empty `thinking` string.